**`scope` and `aud_tenant` reflect the customer's credential**

`scope` and `aud_tenant` in a Claude Managed Agents workload authorization grant (a beta JWT identifying an agent) both depend on how the customer set up its credential. `scope` is the scope configured on that credential, if there is one, such as `tickets:read`. `aud_tenant` is the identifier that you, the server operator, gave the customer's account, such as `acme-prod`. It appears only when the credential includes one.